A publishing house rolled out an internal records server to staff. Engineers running Claude Code in a terminal have it, but Inés, an editor who works in Cowork sessions in the Claude Desktop app, can't find it. The administrator has rechecked the JSON and found no mistake.

The rollout used `managedMcpServers`, the Claude Code managed setting (v2.1.259 or later) that hands remote MCP servers to users. The gap comes from where Inés works. Claude Code doesn't read `managedMcpServers` in the Claude Desktop app's Cowork sessions. It also doesn't read the key in the desktop app's Code tab on a third-party deployment. Users in either place go without the provided servers.

Claude Desktop has its own managed setting with an identical name, but its value is an array with a different entry shape, so the administrator shouldn't copy one into the other.